`commands/lint.md` and `commands/test.md` are the command files whose contents appear in the standard plugin example of plugin-dev's plugin-structure skill, in the anthropics/claude-plugins-official repository. Each opens with YAML frontmatter, a metadata block between `---` lines, containing `name` and `description`. Markdown instructions follow. The lint command of this `code-quality` sample begins:

```markdown
---
name: lint
description: Run linting checks on the codebase
---

# Lint Command

Run comprehensive linting checks on the project codebase.
```